**Can I talk to Claude out loud on my phone, like an actual back-and-forth?**

Yes, that is what voice mode in the Claude apps is for. According to Anthropic's November 20, 2025 article on Claude as a thinking partner, voice mode lets you have natural conversations with Claude on mobile. Anthropic named three uses: brainstorming, quick questions and working through problems. The idea behind it is that some ideas need to be talked through before they are ready to write down. Anthropic listed voice mode as a mobile feature and separately listed dictation, for talking instead of typing, on both mobile and desktop.